**A colleague told me Claude Code can get a second opinion from another model during a task. How do I turn that on, and should I build my workflow around it long term?**

That feature is the advisor tool, which consults a second model for guidance at key moments in a task. You enable or disable it with `/advisor [model|off]`. The command accepts `fable`, `opus`, `sonnet`, or a full model ID, and choosing `fable` requires Fable access.

```
/advisor opus
/advisor off
```

Avoid depending on it long term. The advisor in Claude Code is deprecated, and it turns off starting in January 2027.